A mobile team's tech lead wants Claude to work with the app's code on GitHub through Claude Tag. He has generated a token and is about to paste it into the form for unlisted services, reasoning that GitHub has an HTTP API like any other tool.

That form is Claude Tag's custom connector, and its credential types, such as **Bearer** or **OAuth 2.0 client credentials**, suit many APIs. GitHub repositories have their own route: use the Claude GitHub App rather than one of those credential types.

The lead skips the custom connector for the repositories and configures GitHub access with the Claude GitHub App. Custom connectors remain the right fit for the team's other HTTP APIs that aren't in the **Add a connector** list.